Update Slack Workspace, the beta Claude API endpoint that changes a Slack workspace's stored Claude Tag settings, is all-or-nothing. If any value in the request is refused, no setting in that request is stored. A call to `POST /v1/organizations/claude_tag/slack_workspaces/{id}` that carries several settings therefore never saves the acceptable ones while dropping the refused one.